A finance director has been asked to approve a project in which support staff guide customers through insurance claim forms in real time, and she wants rough figures first. The Form Completion Assistant use case in the partner-built Zoom plugin for Claude includes a cost-benefit analysis for this kind of co-browsing, where an agent views the customer's form through the Zoom Cobrowse SDK.

It estimates three costs:

- Zoom SDK: about $0.05 per assistance minute.
- Development: 2–3 weeks of integration work.
- Agent training: 4 hours per agent.

The SDK figure is per minute of help, so it grows with assistance time, and the training figure grows with the number of agents. These are the use case's own estimates. In its return-on-investment example for 1000 forms a month, it puts the SDK cost at about $500 a month.